**Briefing: the questions Claude asks in privacy triage, and how the output ends**

*Subject:* the `use-case-triage` skill, part of the privacy-legal plugin in Anthropic's claude-for-legal GitHub repository. The skill determines whether a data processing activity needs a privacy assessment, and PROCEED is its classification for an activity that can go ahead.

*Claims that call for more facts.* Two common assurances lead the skill to probe further instead of clearing the activity.

A statement that data is "anonymized" does not automatically produce PROCEED. Claude is instructed to find out the method of anonymization and to ask whether someone could realistically re-identify individuals from this particular data set. The answer matters because, as the skill states, data that is pseudonymized remains personal data under GDPR.

A statement that "we already do something similar" is, in the skill's terms, not a triage at all. Earlier processing that never went through assessment does not grandfather the new activity. The test is whether the new activity differs materially in scale, in purpose or in data category, and where it does, the skill has Claude start the triage afresh.

*How the output closes.* The skill requires a next-steps decision tree at the end, in the form set out under `## Outputs` in the plugin's CLAUDE.md. That tree comes with five default branches:

1. Draft the X
2. Escalate
3. Get more facts
4. Watch and wait
5. Something else

The skill describes these as "a starting point, not a lock-in", and Claude is to adapt them to whatever the triage just produced. The division of labor is stated in one line: "The tree is the output; the lawyer picks."